After moving his test runs into a sandbox on Windows, a game developer finds that a script no longer sees an environment variable he set in his terminal, and that its temporary files are landing in an unfamiliar folder.

Both effects come from how Anthropic Sandbox Runtime (srt) starts processes on Windows, where support is alpha. The command runs as the separate `srt-sandbox` account, and the child inherits that account's isolated profile rather than the developer's. So `%USERPROFILE%`, `%TEMP%` and the `HKCU` registry hive all belong to the sandbox account. The environment is fresh as well. Only two things are overlaid on it: the `PATH` of the broker, which is the process that launches the sandbox, and the generated proxy variables. His variable is neither of those, so it did not carry over from the terminal session.